**Q: First week on the Claude API. I want thinking turned on for Claude Opus 4.6, and I've seen both "enabled" and "adaptive" as the type. Which one did Anthropic suggest?**

Adaptive. When Claude Opus 4.6 came out on February 5, 2026, Anthropic recommended adaptive thinking for it, and the setting is written like this:

```
thinking: {type: "adaptive"}
```

The "enabled" form you saw is manual thinking, where `type: "enabled"` goes together with a `budget_tokens` value. That form was deprecated for Opus 4.6 at the same launch. For new code aimed at Opus 4.6, the adaptive form is the one to write, and examples built around `budget_tokens` show the deprecated style.